`FileMetadata.expiresAt()` reports the expiry of a file stored in the Claude Files API. In the Anthropic Java SDK it returns an `Optional`, and that `Optional` is empty for a file that has no expiry. In the line below, `temporary` is the `FileMetadata` returned by `client.files().upload(...)`, used with no beta header on SDK 2.56.0 or later.

```java
System.out.println(temporary.id() + " " + temporary.expiresAt()); // an Optional
```